**Data Controls for user profiles (beta Claude API)**

Data Controls is a pair of beta Claude API endpoints, one to get settings and one to update them, attached to a user profile. They manage that profile's encryption keys and storage buckets for Claude on Google Cloud's Agent Platform. Two controls are involved: `cmek`, the customer-managed encryption key control, and `storage`, the customer-owned storage control. Both endpoints share one path:

```
/v1/user_profiles/{user_profile_id}/providers/google/data_controls
```